Once installed in Claude Code, the Dynatrace plugin brings data from a Dynatrace environment into the working session. The kinds of data named in its Claude marketplace listing are root cause details, logs, metrics, traces and CPU/memory profiling. This is real data from the user's own environment, used for investigating production issues, reviewing deployments and checking for vulnerabilities.